**Income statement and balance sheet presentation compared**

The financial-statements skill in Anthropic's finance plugin carries reference notes on GAAP (generally accepted accounting principles) presentation. The table sets two of them side by side, as the skill states them.

| | Income statement | Balance sheet |
|---|---|---|
| Standards cited | ASC 220 / IAS 1 | ASC 210 / IAS 1 |
| Main division | Operating and non-operating items are presented separately | Assets and liabilities are split into current and non-current |
| Arrangement | Expenses by nature (materials, labor, depreciation) or by function (COGS, R&D, S&M, G&A) | Assets in order of liquidity, most liquid first |
| US practice | Function is more common for US companies | Liquidity order is standard US practice |
| Shown net | Discontinued operations, separately and net of tax | Accounts receivable net of the allowance for credit losses (ASC 326); property and equipment net of accumulated depreciation |

On the income statement, all items of income and expense recognized in the period are presented, and income tax expense takes its own line. The skill states that extraordinary items are prohibited under both US GAAP and IFRS. The functional labels stand for cost of goods sold, research and development, sales and marketing, and general and administrative. A company that classifies by function discloses depreciation, amortization and employee benefit costs by nature in the notes.

On the balance sheet, current means expected to be realized, consumed or settled within 12 months, or within the operating cycle if that is longer. Goodwill is not amortized and is instead tested for impairment annually (ASC 350). Both operating and finance leases lead to recognition of right-of-use assets and lease liabilities (ASC 842).

The skill does not provide financial advice and calls for review by qualified financial professionals before reporting or filing.